**Q: I'm new to administering Claude Desktop on 3P. A developer's hook in a Code session called a host that isn't on our egress allowlist, and it worked. Is something broken?**

Nothing is broken. In Code sessions of Claude Desktop on third-party (3P), `allowedEgressHosts` limits the shell commands that run inside Claude Code's sandbox, and some things run outside that sandbox. Three of them are hooks that run a command, local (stdio) MCP servers, and Claude Code mods. All three can reach any host that your network allows, no matter what the list contains.

Editing the allowlist therefore won't restrict them. The control you have over these components is limiting which of them are allowed to run.